Browser use in Claude Cowork can be set up for Team and Enterprise plans. Claude Cowork is the Anthropic product for collaborating with Claude on shared workspaces and long-running tasks, and it includes a built-in browser. The Claude Help Center treats this setup for the two plans as its own topic, apart from its article on using the built-in browser.